Writing a reusable report for several teams, a DevOps contractor has already handled where the rule about Slack guests comes from. Next he must show where Claude's instruction text and its model choice originate, and he wonders whether each needs different handling.

In the `anthropic_beta_claude_tag_slack_workspace` data source of the Anthropic Terraform provider (public beta), the `sources` block gives, for each setting, the settings level its value comes from. Both `sources.instructions` and `sources.model` have the same six read-only nested attributes as `sources.guest_policy`:

- `default`
- `slack_channel`
- `slack_default`
- `slack_grid_channel`
- `slack_parent_channel`
- `slack_workspace`

One difference in shape affects his code. `sources.model` is a single block naming the level `model` comes from. `sources.instructions` is a list of every level that contributes text to `instructions`, broadest first, in the order their text is joined, and it is empty when none does.